# Decision guide: AI call or plain code in an email-agent action

A TypeScript action handler in the email-agent demo (anthropics/claude-agent-sdk-demos repository) is the function that runs when a user clicks an action in chat. It can send email text to the AI or process it with ordinary code. Both approaches start from the objects that `context.emailAPI.searchWithGmailQuery` returns, whose fields are snake_case: `message_id`, `subject`, `body_text`, `from_address` and `received_at`.

**The output is written text: call the AI.** The model to follow is "Summarize CEO Weekly Updates" (`summarize_ceo_weekly_updates`, in `agent/custom_scripts/actions/summarize-weekly-updates-from-ceo.ts`), which produces a concise digest of the CEO's weekly emails centered on initiatives and decisions. Code does the preparation: it orders messages newest first by `received_at`, writes each subject and body under a "## Week N (date)" heading, and separates the blocks with `---`. The prompt includes that content and names the five sections wanted: Key Strategic Initiatives, Important Decisions, Company Performance, Team Updates, and Action Items for Leadership.

```typescript
const summary = await context.callAgent<string>({ prompt, maxTokens: 2000 });
```

The returned value is the summary string.

**The output is a yes or no from fixed rules: write a filter.** The urgent-support labeling action never calls the AI. It treats an email as urgent in either of two cases:

- `from_address` includes `@bigclient.com`, `@enterprise.com` or `@fortune500.com`.
- The lowercased `subject` plus `body_text` contains urgent, asap, critical, emergency, down, not working, broken, immediately, production issue, security breach or data loss.

Both lists are hard-coded, and the keyword test matches substrings. The word "breakdown" counts as "down", while an urgent request from another domain that uses none of the listed phrases is skipped.